The team behind a sports-commentary generator has pasted its workspace identifier and region into several source files. Whenever they switch from staging to production, somebody edits those strings by hand and occasionally misses one.

SDK clients for Claude Platform on AWS make that editing unnecessary, because they pick up both values from environment variables on their own. `ANTHROPIC_AWS_WORKSPACE_ID` holds the workspace ID, and `AWS_REGION` holds the AWS region of that workspace. A workspace is bound to one region, so the two values should be set as a matching pair in each environment:

```bash
# Replace these values with your workspace ID and its AWS region
export ANTHROPIC_AWS_WORKSPACE_ID='wrkspc_01AbCdEf23GhIj'
export AWS_REGION='us-west-2'
```

With these exported in staging and production separately, the team can delete the hard-coded strings and ship the same code to both.